A startup founder wonders whether he must automate his entire development process on day one, and what his people will do once it runs largely by itself. Anthropic's AI-native SDLC playbook, a guide to the software development lifecycle (SDLC), advises starting manually: first prompt each step by hand. The end state is a loop in which each accepted artifact, such as an `intent.md` or `spec.md` file committed to version control, fires the next gate. People keep a defined role in that loop. The playbook states that humans remain accountable for every decision that requires judgment, and that their attention shifts along with the artifacts that must be reviewed. Their attention concentrates at the gates, where they review what the agent flagged rather than starting each stage from scratch.